After a network timeout, a furniture shop's product-description service resends its Claude API login request with the very same identity token. The first attempt had actually gone through, and the retry is rejected.

The login is a Workload Identity Federation (WIF) exchange: the service posts a JWT as the `assertion` to `POST /v1/oauth/token` and receives a short-lived Anthropic access token. The shop's JWTs carry a `jti` claim, and such an assertion can be exchanged only once for each issuer. Anthropic treats a repeat exchange with the same `jti` as a replay.

The retry logic should get a new JWT with a different `jti` from the identity provider before trying again. The issuer's `check_jti` field controls this check and is enabled by default. Assertions that have no `jti` claim are not subject to it.